# Troubleshooting: Claude Code's auto memory is off and won't turn on

Auto memory is the set of notes that Claude writes for itself and carries between Claude Code sessions. It is normally on in local sessions, and the `/memory` command offers a toggle that writes `autoMemoryEnabled` to your user settings in `~/.claude/settings.json`.

## The toggle refuses

**Symptom.** The toggle in `/memory` reads:

```text
off · can't be turned on here; use a session started outside Claude Code
```

**Cause.** In two kinds of session the toggle works in one direction only, able to switch auto memory off but not on again. One is a background session. The other is a session that another Claude Code session started, as happens when Claude runs `claude` through its Bash tool.

**Fix.** Run `claude` yourself, directly in your terminal, and use the `/memory` toggle in that session.

## Other reasons it may be off

**A self-hosted environment.** Outside Claude Tag sessions, a session in a self-hosted environment starts with auto memory off by default.

**A project setting.** Look in the project settings file that your sessions load. This entry turns auto memory off for that one project's local sessions:

```json
{
  "autoMemoryEnabled": false
}
```

**An environment variable.** Check whether `CLAUDE_CODE_DISABLE_AUTO_MEMORY=1` is set, since it disables auto memory in local sessions.